A graduate student in bioengineering has an idea for a first human study of her prototype and a generated draft in hand. She asks whether she can plan the study alone or should bring in other people first, and if so, whom.

The clinical-trial-protocol-skill, part of the anthropics/life-sciences repository on GitHub, answers under the heading "PROFESSIONAL CONSULTATION STRONGLY RECOMMENDED". It names three kinds of professionals: clinical trial experts, biostatisticians and regulatory affairs specialists. The skill calls consultation with them essential before proceeding with clinical study planning. Its stated reason is that clinical trial protocols are complex, high-stakes documents requiring expertise across multiple disciplines. For the student, that means consulting all three groups before study planning moves forward.